**Picking the timeout floor for your upstream**

A platform engineer named Tomasz looks after two Claude apps gateway deployments and wants one rule for how low Claude Code's request timeout can go. The right floor for `API_TIMEOUT_MS` depends on the upstream, the service that the gateway forwards requests to.

His first deployment uses a `provider: anthropic` upstream. There he sets `API_TIMEOUT_MS` above the longest time the upstream takes to send its first event.

The second deployment uses a different upstream. For every upstream other than `provider: anthropic`, the value must be more than 20 seconds above the longest time the upstream takes to return response headers. If headers take up to 15 seconds, the timeout must exceed 35 seconds.

One exception applies: on a gateway older than v2.1.229, use the `provider: anthropic` rule whatever the upstream. Tomasz checks each gateway's version before choosing, then adds time for gateway queueing and failover.